A museum's collections assistant wants one Claude Code slash command to add, view, change and remove inventory entries. Leila, the developer, is wary of anything being removed by accident.

The tool-usage guide in the mcp-integration skill of Anthropic's plugin-dev toolkit has a CRUD (create, read, update, delete) pattern for this. The command pre-allows the four MCP (Model Context Protocol) tools in its `allowed-tools` frontmatter and gives each operation its own section. The delete step asks for confirmation first.

```markdown
---
allowed-tools: [
  "mcp__plugin_api_server__create_item",
  "mcp__plugin_api_server__read_item",
  "mcp__plugin_api_server__update_item",
  "mcp__plugin_api_server__delete_item"
]
---

# Item Management

## Create
Use create_item with required fields...

## Read
Use read_item with item ID...

## Update
Use update_item with item ID and changes...

## Delete
Use delete_item with item ID (ask for confirmation first)...
```

Leila substitutes her own names, following `mcp__plugin_<plugin-name>_<server-name>__<tool-name>`, and keeps the confirmation on delete.